Lena's plugin installs in Claude Code keep failing with `installed_plugins.json holds a record under "<id>" that this version of Claude Code cannot read`. Her instinct is to open the file in an editor and cut the offending entry straight away.

Hand editing is the last of three options, and Claude Code's message is meant to be followed in order. The record was most likely written by another version of Claude Code, perhaps a newer one, so the sequence is:

1. Update Claude Code:

```shell
claude update
```

2. If updating isn't possible, use the Claude Code version that wrote the record to uninstall the plugin the message names.
3. Only if neither step helps, remove the record from `installed_plugins.json` manually, and afterwards either restart Claude Code or run `/reload-plugins` in the session.